**Q: What comes back from a vault lookup in the Anthropic Terraform provider?**

Six read-only attributes come back from the `anthropic_beta_vault` data source, which retrieves a vault that stores credentials for use by agents during sessions. They are `archived_at`, `created_at`, `display_name`, `id`, `metadata` and `updated_at`.

Five of the six have the type String, and `metadata` is a Map of String. Because they are read-only, you refer to them elsewhere in a configuration rather than assigning them in the data block. The arguments that you do set are `vault_id`, which is required, and `betas`, which is optional. The provider, published as `anthropics/anthropic`, is in public beta, and breaking changes may require configuration updates.